One file, `CHANGELOG.md`, is all that the `release` job in anthropics/claude-agent-sdk-python accepts from the job where Claude writes the changelog. Unless the file is plain text and free of credential-like strings, it is rejected by both the `release` job and the job that produces it. The changelog work happens once the PyPI upload has finished, in a job without PyPI upload rights or the deploy key: `generate-changelog.yml`.